`name` is the single body parameter of the Claude API's beta Create RBAC Group endpoint, `POST /v1/organizations/rbac_groups`, available to Claude Enterprise organizations only. It is a string that gives the RBAC Group its name. The minimum length is 1 character and the maximum is 255, and uniqueness is not enforced. A valid request body looks like this:

```json
{
  "name": "Engineering"
}
```